"Automate the bookkeeping around incidents" is a recommendation in Anthropic's post "Preparing your security program for AI-accelerated offense" that splits incident work between models and people. During an active incident, models should take notes, capture artifacts, pursue parallel investigation tracks, and draft the postmortem and root-cause analysis. Humans should make the containment calls, disclosure calls, and customer-comms calls. Anthropic adds that human decision speed should never be rate-limited by work better handed to an AI, like evidence collection or write-ups.